The handler in a recipe-import app reads `input.action` to learn what Claude wants done on a cooking site, and it only looks at the first tool call of each reply. It finds no action value and drops half the work.

Claude's browser use tool (`browser_toolset_20260801`, no beta header) shapes its calls differently. The toolset is made of member tools such as `navigate`, `read_page`, `left_click`, `type` and `screenshot`. Each call is its own `tool_use` block, where `name` is the member tool, `"toolset_name": "browser"` marks the toolset, and `input` holds only that member tool's parameters. Claude often makes several calls per turn.

The fix is to go through every `tool_use` block and dispatch on `name`. This applies on Claude Opus 4.8 and later, Sonnet 5 and later, Haiku 5.5, and Fable and Mythos models; Managed Agents doesn't offer the tool.